**Q: In Canopy, pressing / brings up the shortcut help, doesn't it?**

No, that key is ?, while / focuses the filter input. The keyboard navigation scenario in prompts/canopy/BUILD_PLAN.md, the Canopy project management app spec in the archived anthropics/riv2025-long-horizon-coding-agent-demo repository, tests these shortcuts:

- ? opens the keyboard shortcuts reference
- Escape closes a modal or panel
- C creates an issue, and Cmd+Enter submits it
- G then B goes to the Board
- Arrow keys move between cards
- Enter opens issue detail
- M assigns the issue to the current user
- / focuses the filter input
- Cmd+[ collapses the sidebar, and pressing it again expands it